The finance team's invoice-sorting skill was blocked in Claude, and Lena has read its files and trusts its author. She is Primary Owner of the Enterprise organization and wants the clicks to release it.

Skill and plugin security scanning lets an Owner, a Primary Owner, or a custom role with **Libraries** set to **Can manage** allow a version, where its banner shows the option:

1. In **Organization settings**, go to the **Inventory** tab of **Plugins & skills**, or to the **Plugins** page, and select the skill's or plugin's row.
2. In the banner, select **Allow anyway…**. For a waiting update, select **Allow this update anyway…**.
3. In the **Allow this version anyway?** dialog, select **Allow anyway**.

The allow applies to everyone in the organization who has access to the skill.